**How do Snowflake and Databricks each position themselves for someone exporting Claude traces? I remember only one of them being a control plane.**

Both carry that label, with different wording. Snowflake is an agentic control plane with built-in observability and governance. Databricks is a unified AI control plane for observability and evaluation. They share observability, and the second term differs: governance for Snowflake, evaluation for Databricks.

Each is an Anthropic partner for OpenTelemetry tracing, the feature that records Claude Messages API requests, tool uses and Managed Agents sessions as traces. Those traces travel over the OpenTelemetry Protocol (OTLP), and any other platform that accepts OTLP can receive them too, so you aren't limited to these two.